**Splitting the work: who sets up which kind of Claude tracing**

*I'm writing tickets for OpenTelemetry on Claude Platform. Can one ticket cover SDK tracing and API tracing, since setup is presumably identical?*

Write two tickets, because the setup steps differ. SDK tracing involves an install command specific to your programming language and a tracer provider that you set up; the steps are at `https://platform.claude.com/docs/en/manage-claude/opentelemetry/sdk.md`. API tracing involves adding a telemetry destination, which you do either through the Admin API (Claude Platform's organization management API) or in the Console; see `https://platform.claude.com/docs/en/manage-claude/opentelemetry/api.md`. So the first ticket centers on an install and a tracer provider, and the second centers on a destination.